# Pull request: add `render_floor_plan` tool to the Claude API property assistant

**What this adds.** `render_floor_plan` is a user-defined tool, so we own its schema and execute it ourselves. It makes an HTTP call to our rendering service and writes the output file. Application-specific work of this kind is what user-defined tools are for, and they make up the vast majority of tool-use traffic on the Claude API.

**What Claude can see.** Claude gets the schema we send and the result we return, and nothing more. It never receives the implementation, so the retry code in the renderer client and the comments explaining units are invisible to it.

**Bug fixed along the way.** The old follow-up request dropped the assistant turn. The corrected order, in pseudocode:

```
follow_up = [
    original messages,
    assistant response containing the tool_use blocks,
    user message containing the tool_result blocks,
]
```

A `tool_use` block is Claude's request to run a tool, and a `tool_result` block is our report of the output. The results belong in a user message, and the assistant response that asked for them travels in the same request as the original messages.

**Known limitation.** Rendering is slow, and our loop waits for it before replying. The Claude API offers async tools as an option for this case: we would answer the call with a `tool_result` block before rendering finishes, then send the output later. That is left out of this change on purpose. Using async tools means modifying the standard `while` loop keyed on `stop_reason`, and every other tool in the assistant shares that loop, so it gets a separate review.